Delete Service Account Workspace Member, a beta organization endpoint of the Claude API, has no effect on a service account's implicit membership in the default workspace. A request to `DELETE /v1/organizations/workspaces/{workspace_id}/service_accounts/{service_account_id}` that targets this implicit membership returns HTTP 200 but is a no-op, a call that succeeds while changing nothing. The membership persists afterward. For the default workspace, a 200 status is therefore no proof that the service account lost access.